Students in Lena's Windows tutoring app switch their cameras on and off all lesson, and she wants each tile to follow along without touching her own preview.

The Zoom plugin for Claude, in `anthropics/knowledge-work-plugins`, handles this in the delegate of its Windows Video SDK example. The callback `onUserVideoStatusChanged` walks `userList` with `GetCount()` and `GetItem(i)`. It skips the local user from `getSessionInfo()->getMyself()`, whose video is subscribed separately. For everyone else it reads `user->GetVideoPipe()->getVideoStatus()`, then calls `SubscribeToUser(user)` when `status.isOn` is true and `UnsubscribeFromUser(user)` otherwise. Both methods belong to `m_videoManager`, the example's `VideoCanvasManager` helper.

```cpp
void onUserVideoStatusChanged(IZoomVideoSDKVideoHelper* helper,
                               IVideoSDKVector<IZoomVideoSDKUser*>* userList) override {
    IZoomVideoSDKUser* myself = g_sdk->getSessionInfo()->getMyself();

    for (int i = 0; i < userList->GetCount(); i++) {
        IZoomVideoSDKUser* user = userList->GetItem(i);
        if (user == myself) continue;

        ZoomVideoSDKVideoStatus status = user->GetVideoPipe()->getVideoStatus();
        if (status.isOn) {
            m_videoManager->SubscribeToUser(user);
        } else {
            m_videoManager->UnsubscribeFromUser(user);
        }
    }
}
```